It is early evening, and the only in-house lawyer at a small company hears that a competitor is alleging an IP violation. Half the facts are missing and the engineers who know the history have gone home. He wonders whether a write-up is worth asking for before the picture is complete.

The `/brief` skill in Anthropic's legal plugin addresses this case in its notes for incident briefs, which are rapid briefings on developing situations that need immediate legal attention. The instruction to Claude reads: "Speed matters. Produce the brief quickly with available information rather than waiting for complete information". He can run `/brief incident` tonight with what he has. The template has an "Information Gaps" section for what is not yet known and needs to be determined, so missing facts have a place in the brief.